**Q: I'm writing a multi-cloud wrapper with a single "fast" flag for Claude Fable 5.2. Can it map to the same request field everywhere?**

Not quite; it needs two branches. On the Claude API, on Claude Models on Google Cloud (Anthropic managed), and on Claude Models on Google Cloud (Google managed), the flag maps to `speed: "fast"`. Google Cloud sets the prices on the Google managed offering.

Claude in Microsoft Foundry works differently. Fast mode there is supported for deployments hosted on Anthropic and has its own model ID, so the wrapper should send requests to a `claude-fable-5-2-fast` deployment and leave `speed` out. For any other platform, consult the "Availability of fast mode" list and remove `speed: "fast"` if the model isn't shown.